An airline crew-scheduling tool written in Java needs only Claude's concluding answer after several tool calls. Its developer saw a colleague's Python code finish the job in one call and is hunting for the matching method.

There is none to find. `BetaToolRunner`, the beta tool runner in Anthropic's Java SDK that executes Claude's tool calls automatically, has no `until_done()` shortcut. The runner is iterable, so the approach is to iterate to exhaustion and keep the last message. In this example `getWeather` and `calculateSum` are `BetaRunnableTool` objects created earlier:

```java
AnthropicClient client = AnthropicOkHttpClient.fromEnv();

BetaToolRunner runner = client.beta()
    .messages()
    .toolRunner(MessageCreateParams.builder()
        .model(Model.CLAUDE_OPUS_5_6)
        .maxTokens(1024)
        .addUserMessage("What's the weather like in Paris? Also, what's 15 + 27?")
        .addTool(getWeather)
        .addTool(calculateSum)
        .build());

BetaMessage finalMessage = null;
for (BetaMessage message : runner) {
    finalMessage = message;
}
```

Each pass overwrites `finalMessage`, so when the loop exits it holds Claude's last message, with blocks available through `finalMessage.content()`.